A junior banker wants the top of each target profile to show the company's name in a solid navy strip, and he is curious how the Word file gets that look without a black block appearing behind the text.

The S&P Global plugin's tear-sheet skill, in anthropics/financial-services, does it with `createHeaderBanner`. The function returns an array of two docx elements, `[banner, kvTable]`: a banner paragraph and a key-value table. The banner holds the company name, left-aligned, in bold white at size 36. Sizes are in half-points, so that is 18pt. The paragraph settings are:

```javascript
shading: { type: ShadingType.CLEAR, color: "auto", fill: COLORS.PRIMARY },
spacing: { after: 0 },
alignment: AlignmentType.LEFT,
```

`COLORS.PRIMARY` is 1F3864. The fill is applied with `ShadingType.CLEAR`; the skill warns that SOLID shading causes black backgrounds. Spacing after the banner is 0.